"Open questions," in the memo skill of the legal-clinic plugin from Anthropic's claude-for-legal repository, means the things a case analysis memo cannot answer without more information. The skill sorts them into three kinds. Factual questions cover what is not yet known from the client. Legal questions cover what needs research, and they feed the plugin's `/research-start` command. Strategic questions are judgment calls for the student and the professor, listed for discussion between them.